Base44 is a vibe-coding platform that allows anyone, regardless of technical ability, to build full stack applications and websites. Its customer base covers a wide range, from small businesses that have no developers to companies that use the platform to build full SaaS (software as a service) products. Anthropic described the platform this way in a customer story dated July 15, 2026.